Different people own different parts of the shared Claude setup for Slack at a satellite-imaging company: one writes the guidance, one manages code access, one curates add-ons. Every edit currently emails all three.

Routing is possible with the Claude Tag Activity Feed. A change to a Bundle's instructions, repositories, or plugins records `ccr_agent_proxy_profile_updated`, and its `updated_fields` list names the part: `system_prompt_addendum` for instructions, `github_installation_permissions` for repositories, and `plugin_ids` for plugins.

```python
PART = {
    "system_prompt_addendum": "instructions",
    "github_installation_permissions": "repositories",
    "plugin_ids": "plugins",
}
```

The Python notifier looks up each name and emails that part's owner, identifying the Bundle by `profile_id`. The guidance owner's email can't quote the new wording, because the event doesn't hold the instruction text. The Claude Tag API is a beta for Claude Enterprise organizations only.